# Troubleshooting: POST requests fail after allowing a host in a Claude Tag Bundle

**Symptom.** You created a Bundle Domain, the network rule that allows or blocks requests in the sessions that can use a Claude Tag Bundle. Reads from `example.com` work, but `POST` requests or calls to another port do not.

**What was sent.** The rule came from the beta Claude API endpoint `POST https://api.anthropic.com/v1/organizations/claude_tag/bundles/$BUNDLE_ID/domains`, where `$BUNDLE_ID` is the Bundle's `capp_` identifier:

```bash
curl https://api.anthropic.com/v1/organizations/claude_tag/bundles/$BUNDLE_ID/domains \
    -H 'Content-Type: application/json' \
    -H 'anthropic-version: 2026-10-21' \
    -H 'anthropic-beta: experimental-claude-tag-2026-10-21' \
    -H "Authorization: Bearer $ANTHROPIC_API_KEY" \
    -d '{"action": {"type": "allow"}, "match": {"hosts": ["example.com"]}}'
```

**Cause.** An allow that names no `methods` and no `ports` covers only `GET`, `HEAD`, and `OPTIONS` on port 443. Allowing a named host also stops other methods that only the environment allowed, so a `POST` that used to pass can stop working.

**Check.** Read the `match` object in the response. It lists `condition`, `hosts`, `methods`, `path_patterns`, and `ports`. With the defaults in effect you see `"methods": ["GET", "HEAD", "OPTIONS"]` and `"ports": [443]`. A null `condition` means that no CEL expression narrows the rule.

**Fix.** Name what the sessions need when you create the rule:

```json
{
  "action": {"type": "allow"},
  "match": {
    "hosts": ["example.com"],
    "methods": ["GET", "HEAD", "OPTIONS", "POST"],
    "ports": [443]
  }
}
```

A null `methods` covers every method, including `POST` and `DELETE`. `ports` cannot be null for an allow, so list each port number. In an Anthropic-hosted environment, Bundle Domains do not apply to Claude's fetch tool or to API requests and Git operations on GitHub.